**Worked example: adding a memory store to the Slack bridge**

Suppose the Slack × Claude Managed Agents quickstart, found at `managed-agents/slack` in anthropics/claude-quickstarts, already answers mentions, and its user wants information to persist across sessions. The quickstart's extension for cross-session persistence is a memory store.

*Check the shapes.* The project's CLAUDE.md tells Claude to invoke the `/claude-api` skill first and treat it as the source of truth for SDK calls instead of guessing field names. Memory stores are among the topics in the Managed Agents API reference it loads, alongside agents, sessions, environments, events, webhooks, outcomes, multiagent and vaults. Exact shapes come from its `shared/managed-agents-*.md` docs.

*Add a file.* In this project a new resource is one more file, here `memory_stores/<name>.yaml`. The pattern also covers `vaults/<name>.yaml` and another `agents/<name>.md`.

*Apply it.* The full command is `ant apply --yes agents environments memory_stores vaults`, naming whichever directories exist. With no `vaults` directory, it becomes:

```bash
ant apply --yes agents environments memory_stores
```

The directories are named explicitly rather than using `.`. Claude passes `--yes` since it has no terminal in which to answer the confirmation prompt, or it can use `--dry-run` to show the plan first. Applying creates the store and records it in `claude-lock.json`.

*Read the ID.* In `src/resources.ts`, the store's ID is read the way the agent's is.

*Attach the store.* On `sessions.create`, pass the resource with the store's ID from `claude-lock.json`:

```
resources: [{type: "memory_store", ...}]
```